**Publishing a plugin without zipping it first**

Zipping is optional when a Claude Enterprise organization publishes through the Plugins API: a new plugin or a new version can be sent as a set of individual files. A team that prefers to ship one build artifact sends a single ZIP file instead, named for example `release-notes.zip` or `release-notes.plugin`. If the packaging tool puts everything under one folder such as `release-notes/`, that wrapper is accepted. Loose files and a single archive are the two upload forms for both the create-plugin and create-version endpoints.